At a health insurer, an analyst named Rosa has used Claude only for chat and now wants to automate reports with code. The seat administrator is about to upgrade her license and regards it as a thirty-second change.

One step comes first when the Claude Enterprise organization has the HIPAA configuration applied: Rosa should back up her local work before she is given access to Claude Code. This holds for any member getting access, and it includes moving someone from a **Chat** seat to a **Chat + Claude Code** seat. Afterwards, the member's computer can permanently delete work that has been idle for 30 days, or for the cleanup period that's set. The administrator should ask for the backup, wait for Rosa to finish, and only then change the seat.